**What is the Outreach plugin in the Claude marketplace for?**

Outreach is listed as a plugin in the Claude marketplace on claude.com, where it can be added to Claude. According to its listing, the plugin brings Outreach knowledge and actions into Claude. Outreach names three aims for teams that use it: moving faster, combining insights across systems, and completing advanced revenue tasks without switching tools. The listing runs under the tagline "Unleash your team's best performance with Outreach AI." Those benefits are the listing's own description of the plugin.